Confirmation is requested before any sensitive action runs, and a user's writes cannot go beyond what that user could already do in the Payhawk app. An organization's roles, spend policies and approval workflows are also respected by each action taken. These are the limits that Payhawk's Claude marketplace listing claims for the Payhawk plugin, which brings spend management into Claude.